Luis administers Windows desktops for an engineering team. Some machines have Git in the standard place, some have it on a second drive, and a few have both. He wants to predict which bash Claude Code will pick up on each.

When the `CLAUDE_CODE_GIT_BASH_PATH` variable isn't set, Claude Code on Windows searches for `bash.exe` in a fixed order:

1. The default install locations, `C:\Program Files\Git` and `C:\Program Files (x86)\Git`.
2. The `git` found on `PATH`, taking `bin\bash.exe` from that Git installation.

A machine with both copies therefore uses the default location first. A machine with only the second-drive copy depends on that `git` being on `PATH`. The second step has an exception: Claude Code skips a `git` in the launch folder, or below it in a path containing `node_modules` or a virtual-environment folder. To choose an installation explicitly, Luis sets `CLAUDE_CODE_GIT_BASH_PATH`.